The final `message_delta` event is where a streamed Claude API response delivers the fallback credit fields. Under the fallback credit beta, a refusal can include `stop_details.fallback_credit_token`, which a retry on a fallback model redeems, and `fallback_has_prefill_claim`. When streaming, both arrive together in that last `message_delta`. Both are `null` if the refusal doesn't meet the conditions for a token.